# Briefing: Materials That Accompany the mcp-integration Skill

The plugin-dev plugin in the GitHub repository anthropics/claude-plugins-official is a toolkit for building Claude Code plugins. One of its seven skills, `mcp-integration`, covers Model Context Protocol (MCP), which gives plugins structured tool access to external services and APIs. The skill addresses four server types (stdio, SSE, HTTP and ws, the last meaning WebSocket) and backs its main document with three layers of material.

**Reference files** hold the detailed explanations:

- `references/server-types.md` goes deep on each server type.
- `references/authentication.md` covers authentication patterns and OAuth.
- `references/tool-usage.md` deals with using MCP tools in commands and agents.

**Example configurations** sit in `examples/` and are described as working examples:

- `stdio-server.json` configures a local stdio MCP server.
- `sse-server.json` configures a hosted SSE server that uses OAuth.
- `http-server.json` configures a REST API with token auth.

**External resources** lie outside the plugin:

- The official MCP docs are at https://modelcontextprotocol.io/.
- Claude Code's MCP docs are at https://docs.claude.com/en/docs/claude-code/mcp.
- The MCP SDK is the package `@modelcontextprotocol/sdk`.

These layers can be combined for a single job. A developer connecting a hosted service through OAuth could read about SSE in `references/server-types.md`, turn to `references/authentication.md` for OAuth, and start the configuration from `sse-server.json`. Someone writing a command that calls the resulting tools would then open `references/tool-usage.md`.